The earnings-analysis skill's workflow in Anthropic's anthropics/financial-services repository applies a three-month rule to any earnings release Claude finds. Claude is told to look at the release date and calculate whether it falls within the last 3 months from today's date. If it does, Claude moves to the next step. If the release is older than 3 months, the workflow treats it as the wrong quarter and has Claude search again for a more recent one.